**Q: Will the questions from `k12-check-for-understanding` use the wording of the standard? It seems like the most precise option.**

No. Anthropic's skill notes that standard wording is written for adults, so Claude quotes it verbatim in the teacher's meta block and says the same idea in students' words in the item. Every string a student reads sits at the grade's reading level: stems, choices, directions and figure `<title>`/`<desc>`. Above-grade wording puts a second question inside the first, and a student can land on a wrong choice that reports a misconception they don't have. Terms the grade's instruction teaches stay, such as *numerator*, *denominator* and *equal parts* in grade 3. Other words are ones the grade already has: *split into 4 equal parts*, not *partitioned into fourths*, and *find*, not *determine*.